Two revisions of the same print, or part drawing, circulating at once can look like a nuisance, but the discrepancy is often the finding itself. That observation comes from the `ncr-writeup` skill in Claude for Manufacturing, and it shapes how the skill writes the nonconformance report: both revisions go on record, along with a statement of which revision the part was actually built to.